**What a timesheet intake report states**

After hours are read in for payroll, an owner can be told four things: how many people are in the run, how many hours were readable, which shifts lack a clock-out (by person and day), and which mid-period new hires need their hours confirmed (with start date). A sample report of this kind counts 5 people and 214 readable hours, names Marcus for a missing clock-out and names Dee as the new hire. It concerns the sample company Okonkwo Mechanical and closes the timesheet intake reference for payroll-prep, a skill in Anthropic's Small Business plugin.